Approval of outgoing work stays with the user when Claude delegates marketing and sales tasks to this AI growth agent. A blog post to publish, a social media post to put up, an ad campaign to launch or a follow-up to send lands in the user's review queue, where each item needs the user's own approval. That approval is given in an app inside Claude, the Revnu app, under the rule stated in the Revnu connector's marketplace listing.